Zapier for Real Estate can be used in two ways, according to its Claude marketplace listing: once from a chat, or as an automation. The tasks the listing describes for the plugin include finding and updating contacts, adding notes and tasks, texting new leads within minutes, posting new listings and opening a Dotloop loop when a deal goes under contract.